After testing three ways to trim a long tool list, a graduate student has code and benchmark numbers scattered across personal repositories. He asks whether the Model Context Protocol (MCP) community has a dedicated shelf for this kind of material.

One is proposed but not yet underway. The agenda of the MCP Progressive Disclosure Working Group, which explores how to organize tools, resources, prompts and tasks beyond flat lists, includes an "Experimental findings repo section." It would be a dedicated section of the group's repository for implementations and evaluation results. Its status is Proposed, and its champion is still to be determined. The student should not expect to find the section in place; he can raise his findings with the group and ask about the item's progress.